**Comparison: Civic IQ's Free Plan and Paid Plans**

Civic IQ, the Claude marketplace listing for companies selling to US state and local government, cannot be used without a Civic IQ account. A free plan is available and needs no credit card. The features divide between the free plan and the paid plans as follows.

| Feature | What it covers | Plan |
|---|---|---|
| RFP search | Open and past solicitations (RFPs, RFQs and bids) | Included in the free plan |
| Signal search | Projects that agencies discuss in public council and board meetings | Included in the free plan |
| Contact lookups | Decision-makers at an agency, by name and job title | Limited on the free plan |
| Vendor spend | Which vendors agencies pay, and for what, line by line | Paid plans |
| Contracts | Public contracts | Paid plans |
| Nearby agencies | Government agencies near a location | Paid plans |
| Digest workspaces | Signals from the user's saved Civic IQ digest workspaces | Paid plans |
| Alerts | A saved search whose new results arrive by email daily or weekly | Paid plans |

A free account therefore lets a seller search solicitations and meeting signals and look up a limited number of agency contacts. A seller needs a paid plan to see line-by-line payments to vendors, to find agencies near a location or to have new results emailed on a schedule. Civic IQ's searchable data also includes purchase orders, which its listing names together with public contracts.